**Q: Could someone paste a full headers dict for a hand-written Claude API call in Python that also carries OpenTelemetry trace context? I'm unsure whether I should type the `traceparent` value in myself.**

Let OpenTelemetry fill that one in. Build the dict with three headers: your API key, read from the `ANTHROPIC_API_KEY` environment variable, the API version `2026-10-21`, and the JSON content type. Then pass the dict to the propagator's `inject` method, which adds `traceparent` for the active span:

```python
import os

from opentelemetry.trace.propagation.tracecontext import TraceContextTextMapPropagator

headers = {
    "x-api-key": os.environ["ANTHROPIC_API_KEY"],
    "anthropic-version": "2026-10-21",
    "content-type": "application/json",
}
TraceContextTextMapPropagator().inject(headers)
```

This approach is for requests made without the Anthropic SDK, and it connects the API spans to your own traces.